Skills in the Claude for Manufacturing plugin may not make arbitrary calls to Infor M3; they are confined to a fixed list. That list doubles as a translation guide between the two supported ERP systems, since each entry names something the plugin reads (part master, sales orders, suppliers and so on), the matching Oracle NetSuite record and the matching M3 call. It is the record-by-record table in the plugin's shared `erp-connectors.md` file.